**The new release refuses to start beside the old one**

A developer upgrading a warehouse-inventory assistant believes that he shut everything down, yet the upgrade halts and the log complains about leftovers from the previous version.

The message in self-hosted Claude Managed Agents reads `servers of another release are still running`. It means that the migration, the database schema change that runs before the servers start, was refused. The refusal left his database unchanged.

To proceed, he repeats the upgrade from the step called "Stop running work" and confirms that every server stops. One timing detail explains why the message can appear when nothing seems alive: a server that didn't shut down cleanly still counts as running for 20 seconds. If one of his servers ended that way, he waits 20 seconds before continuing.